**No trace in the access logs**

Tomás maintains the servers for a freight company's tracking dashboard. A colleague added the dashboard to their MCP App as an embedded site, a website that the app loads in an `<iframe>` inside its view in Claude. The frame is blank, and Tomás has spent an hour searching the dashboard's access logs without finding a single matching request.

The browser's developer console on the Claude page explains the silence. It shows a Content Security Policy error that names `frame-src`. That error means Claude didn't allow the site's origin for this view (one rendered instance of the app's UI), and in that case the site receives no request at all. The dashboard's logs have nothing to show, so Tomás turns to how the origin was declared in `frameDomains` and whether Claude allows origins for their kind of connector.